A data-analysis product on Claude Opus 5.5 serves quick spreadsheet questions and long multi-step investigations. Its lead engineer has finished testing fixes to the code that edits chat history, and has drafted a report with one overall average.

The three-arm protocol for preserved thinking calls for a fuller layout. Preserved thinking is the Claude API check that invalidates `thinking` blocks after an edit to earlier conversation content. Results are reported side by side per traffic class, so quick questions and long investigations each get their own comparison. Each comparison holds three eval scores: Arm 1 (today's harness, existing score), Arm 2 (today's harness with `drop_block`, which drops invalidated reasoning) and Arm 3 (the fixed harness with `drop_block`). Token usage sits beside the scores. There are two drop counts, one from Arm 2 and one from Arm 3, the arms run with `drop_block`.